A junior developer merges AI-written code whenever it looks tidy. Twice now, a teammate has found that the code solved a slightly different problem from the one in the ticket. The missing habit has a name in the AI Fluency Framework, taught in the Claude Academy course "AI Fluency: Framework and Foundations": Discernment, one of the four competencies called the 4Ds. Discernment is the competency of evaluating AI outputs and behaviors, and it requires thoughtful, critical evaluation of outputs in order to work within the system's constraints. For this developer, that means reading the code against the ticket before merging, questioning whether it does what was asked, and also judging how the AI behaved during the work, since Discernment covers behaviors as well as outputs.